Priya, a backend developer at a logistics startup, typed a request to `@claude` in a GitLab issue, waited twenty minutes and got no reply. She was about to rotate her API key.

Her team uses Claude Code for GitLab CI/CD, a beta integration maintained by GitLab, in which Claude Code runs as a job inside a pipeline. When it ignores `@claude` commands, the first thing to verify is that the pipeline is being triggered at all. A pipeline can start manually, from a merge request event, or through a note event listener or webhook that reacts to comments. Priya should look for a pipeline that corresponds to her comment. If none started, she should examine the trigger her team chose, including the job's `rules` in `.gitlab-ci.yml`, before she suspects the credentials.